A volunteer coach built a team schedule as an artifact in Claude. Parents left comments on it, and she has revised it many times. She hopes that downloading her account data will back all of this up.

A Claude data export won't serve as that backup, because it lists artifacts as links. It doesn't include artifacts' text, files, saved data, comments, or earlier versions, and files uploaded to artifacts are left out as well. One caveat applies to saved data: Anthropic is removing artifacts' saved data from exports, and until that change reaches her account, her export may still include it. For her own copy of the schedule, the coach can open the artifact in Claude and export or download it, if that option is available.